A tabletop role-playing app lets five players type their moves to a game-master agent at the same moment. The developer built a holding list that releases one move, waits for the reply, then releases the next.

Claude Managed Agents already queues messages. Events sent to a session (one run of an agent) while it is `running` or `idle` are processed in the order sent, so the app can forward each move as it arrives without waiting for a response.

Two states still need handling in the client, because in them the session accepts only settle events. One is `stop_reason: requires_action`, where the session is waiting on the client and a `user.message` gets a 400 unless the session has async tools. The other is a pause at `budget_reached`, which ends when the budget is changed or removed. Hold the players' moves back in those two cases.